The Claude Science desktop app is no longer offered for download. That includes downloading it to install it again and downloading it to install on another computer. The standalone app has closed, with access ending on December 16, 2026 for Pro, Max, Ultra and Team plans and on January 8, 2027 for Enterprise plans, and Claude Science is now in Claude.